On a cycling club's laptop sits `data.csv`, a season of race times. The volunteer who maintains the club's website wants an agent to rank the riders, but the agent runs in a remote sandbox and cannot see the laptop's disk.

With Claude Managed Agents (beta, header `managed-agents-2026-04-01`), the file has to be uploaded before a session can use it. The Files API handles the upload, shown here with the Python SDK's `client`:

```python
file = client.files.upload(file=Path("data.csv"))
print(f"File ID: {file.id}")
```

The call returns an object whose `id` is the file ID. Uploading does not yet place anything in a sandbox. The volunteer keeps `file.id` and passes it as `file_id` when mounting the file in a session, which is the second step. Sessions on Amazon Bedrock get files without the Files API.